A French-language intranet for a retail cooperative needs translated labels for Claude's security controls. The first draft keeps a dictionary whose keys are the English names, such as "Single sign-on (SSO)".

Those keys are fragile. In Security posture results from the Compliance API, `display_name` is English display text whose wording can change, and the same is true of `current_value` and `desired_state`. A reworded name would no longer be found in the dictionary.

The stable handle is `id`, the control's identifier, which is the same for every organization and never changes. In Python, the translation table can be keyed on it, with the English name as a fallback:

```python
labels = {
    "sso_enabled": "Authentification unique",
    "directory_sync_enabled": "Synchronisation d'annuaire",
}
label = labels.get(control["id"], control["display_name"])
```

One table then serves every organization that the cooperative reads.